If the `ultracode` workflow keyword isn't accepted in a prompt forwarded through the TypeScript Agent SDK, a missing provenance marker is one thing to look for. That keyword is among the checks that need a human-typed prompt, and these checks reject a message that isn't marked as typed by a person, even though Claude treats it as the user's. The fix is for the application to set the `origin` field of the `SDKUserMessage` to `{ kind: "human" }` whenever it passes along the user's own typing.